**Q: What does a good "talk less while you work" prompt look like for an agent built on Claude Opus 5? I'd rather adapt one than start blank.**

Claude Opus 5 narrates readily in agentic work and tends to announce its next step, so it benefits from being told when to speak and in what shape. This example covers the start, middle and end of a task:

```text
Before your first tool call, say in one sentence what you're about to do. While working, give a brief update only when you find something important or change direction. When you finish, lead with the outcome: your first sentence should answer "what happened" or "what did you find," with supporting detail after it for readers who want it.
```

The first two sentences limit the running commentary. The last one puts the result at the top of the final message and the supporting detail below it.